When an MCP OAuth credential stored in a Managed Agents vault authenticates successfully against its MCP server during a live check, the Claude API reports the verdict `"valid"`. Two other verdicts are possible, `"invalid"` and `"unknown"`. Code that needs a single overall answer about the credential reads it from the top-level `status` field of the object returned by the beta endpoint `POST /v1/vaults/{vault_id}/credentials/{credential_id}/mcp_oauth_validate`.